Phase 8, Literature Benchmarking, of the Optimization Function Selection reference (scientific-problem-selection skill, Anthropic's bio-research plugin) tells Claude to use PubMed to benchmark impact in the user's area through three kinds of search. Impact exemplars are papers the user considers high-impact, examined for their implicit or explicit framework, axis scores and reasons for success. Analogous projects are similar approaches or systems, examined for how they were evaluated, the impact they achieved and their framing. Field expectations cover whether basic science papers are common, whether technology development is valued and what impact is "good enough."